# The Content Security Policy on Claude Code artifacts

A Claude Code artifact is a live, interactive web page that Claude Code publishes from a session to a private URL on claude.ai. Every artifact is served under a strict Content Security Policy (CSP), a set of rules that limits what the page can do.

## What the policy lets in

Typefaces can come from Google Fonts. Scripts can come from six public CDN hosts:

1. cdnjs
2. Tailwind
3. jQuery
4. unpkg
5. Plotly
6. jsDelivr, on selected paths only, such as `/npm/`

## What the policy keeps out

A script hosted anywhere outside that list is blocked. The restriction extends beyond scripts: an image served from your own server fails to load, and a `fetch`, XHR, or WebSocket call to your own API fails as well.

Connector calls take a different route. When an artifact pulls data through an MCP connector, the request goes through claude.ai, and claude.ai makes the network call itself.

## Rules for the page file

Two further constraints apply to the file that gets published. The first concerns its content. Claude publishes the page as HTML, and publishing fails when the page doesn't decode as text or when it contains the replacement character `U+FFFD`.

The second concerns its location. When the file sits at a path that names a network host, Claude Code refuses it without reading it. Windows has an exception to this rule for mapped drives.